# Bash tool or code execution tool? A side-by-side comparison

Both of these Claude API tools let Claude run commands, and developers often confuse them. The deciding question is where the commands execute.

| | Bash tool | Code execution tool |
| :-- | :-- | :-- |
| Category | Anthropic-schema client tool | Server tool |
| Who executes | Your application | Anthropic's infrastructure |
| What runs | Shell commands | Python and Bash code |
| Environment | A persistent session that maintains state | A sandboxed container |
| Handler code | You write it | None |

An Anthropic-schema client tool is one whose schema Anthropic publishes and trains Claude on. The execution stays with you: Claude emits a `tool_use` block, your code carries out the operation, and your next request returns a `tool_result`. The group consists of the bash, text editor, memory, computer use and browser use tools.

**Choose code execution** for analyzing data and generating files, such as computing monthly totals and writing them out, when you want no execution code of your own.

**Choose bash** when your application should run the shell, for example to build a project in a session where one command depends on the state that the previous command left.

Two other client tools pair naturally with bash. The text editor tool views and modifies text files, which lets Claude debug, fix and improve code. The memory tool stores information in files you control and retrieves it in later conversations, so notes from Monday's debugging session can be read on Tuesday. Each of them needs your application to run the call.